**I'm mapping Compliance API errors to exception classes keyed on `error.type`. Any gaps in that design?**

There is one that will affect deletes. The type `invalid_request_error` appears on both 400 Bad Request and 409 Conflict responses, so the type alone cannot separate them. A 409 means the request was well-formed and authorized but conflicts with the resource's current state, such as deleting a classic project that still has chats attached. Include the HTTP status in the key:

```python
ERROR_KINDS = {
    (400, "invalid_request_error"): "bad_request",
    (409, "invalid_request_error"): "state_conflict",
}
```

In this Python mapping, a state conflict calls for changing the resource's state (detaching child resources, for example) and then retrying.